A participant skips a step that the study plan requires, and a new research nurse asks whether that counts as a departure from the plan when no staff member did anything wrong.

It does under the example definition in section 10.1.10 of FDA-Clinical-Protocol-Template.md, the template in Anthropic's clinical-trial-protocol skill in the anthropics/healthcare repository. That customizable text defines a protocol deviation as "any noncompliance with the clinical trial protocol, International Conference on Harmonisation Good Clinical Practice (ICH GCP), or Manual of Procedures (MOP) requirements." The noncompliance may be on the part of the participant, the investigator or the study site staff. The text also says who responds: as a result of deviations, corrective actions are to be developed by the site and implemented promptly. In a trial using this wording, the nurse's site develops the corrective action even though the participant caused the deviation.